**Q: Our Claude Code sessions would like to deploy code using the self-hosted Agent Proxy's cloud identity. Are there accounts or projects where that's off limits?**

Yes. Don't grant the self-hosted Agent Proxy's AWS or Google Cloud identity rights to change VMs, read disks, or deploy or run code in any account or project that hosts the proxy, a runner, or the orchestrator.

The limit extends further than where those components run. It also applies in any account or project that has the proxy's cloud identity or its secrets.

These rights matter because, by default, sessions can make whatever calls the identity has permission for on the hosts listed in its entry in the proxy's secrets file. Apply the limit before you add that entry.